Analytics agents, by Anthropic's account, use excuses to skip the governed semantic layer and write raw SQL. A request may appear to need a join, but the metric layer already encapsulates its joins. It may appear to need custom date filters or cohorts, but time-dimension specs handle those. Anthropic rebuts such arguments ahead of time in Claude's instructions, collecting them in a block headed "Don't bail early" within the warehouse skill skeleton it published on June 3, 2026.